**A turn you can't take back with a continue request**

Continue requests on a Claude API message thread (beta) add new messages to a server-held conversation and cannot remove what is stored there. This matters when Claude declines a turn, because the server might be holding that turn. The way out is a create request for a new thread in which the triggering turn is dropped or rephrased. With the SDK thread helper, no extra code is needed, since it doesn't retain that turn and its following turn creates a new thread. The signal to watch for is `stop_reason: "refusal"` in the response.